Dmitri maintains firmware on a remote Linux build server. He wants Claude to read the vendor's reference folder there but never rewrite it, and so far he has simply repeated "don't edit that folder" in every prompt.

In a third-party deployment of Claude Desktop, his administrator can mark the folder `ro` (read-only) in the `allowedWorkspaceFolders` configuration key. Claude Desktop v2.31226.0 (2026-10-08) changed that key so that, in SSH sessions, Claude's file tools could no longer modify a folder marked `ro`, the same as in a local Code session.

The protection had exceptions. It was not enforced on Windows hosts, and it was not enforced on a host that had Claude Code managed settings of its own. Dmitri's server is Linux, so he should check whether it carries such settings. The key's help text listed the other limits.